An engineer at a recruiting agency has a bot that must appear in Zoom interviews, get a token before joining, and collect Zoom's recording once each call is over. One piece of guidance does not seem to cover all of it.

The Zoom plugin's `meeting-sdk/linux` skill handles this with a skill chain, a primary skill plus others added when needed:

- `meeting-sdk/linux` is primary, covering the visible participant, the join flow and raw recording control.
- `zoom-rest-api` is added when the bot has to fetch OBF/ZAK tokens (the tokens used for external meetings), schedule meetings, or enable account-side cloud-recording settings.
- `zoom-webhooks` is added when Zoom cloud recordings have to be retrieved after the meeting ends.

Because this bot joins, needs a token and collects a cloud recording afterward, the engineer's project calls for all three skills.